`claude plugin tag` runs several checks before it creates a release tag for a Claude Code plugin. It validates the plugin. When the plugin directory is inside a marketplace checkout, it confirms that `plugin.json` and the marketplace entry give the same version. It needs a clean working tree under the plugin directory, and it refuses to proceed when the tag already exists.

```bash
claude plugin tag --push
```